An engineer building a code-review agent wants it to keep notes on a repository's conventions. Her first plan is a database plus two custom tools, one to save a note and one to look notes up.

Claude Managed Agents offers a simpler route in beta: the memory store, a collection of text documents scoped to a workspace and optimized for Claude. Once attached to a session, the store shows up as a directory mounted inside that session's sandbox. The agent reads and writes there with the same file tools it uses on the rest of the filesystem, so her save and lookup tools are unnecessary. She does need the agent toolset enabled at agent creation.

Two setups work differently. Self-hosted sandboxes receive a downloaded, synced copy instead of a live mount, and on Amazon Bedrock the agent uses memory tools that the service runs.